**Running the refresh sample on several replicas**

A service with multiple replicas needs more than Anthropic's Linked billing token refresh sample (Claude Platform OAuth, beta) supplies. Its Python lock doesn't reach other replicas:

```python
connection_locks: defaultdict[str, threading.Lock] = defaultdict(threading.Lock)
```

Add a shared lock, plus a way to pause other customers' refreshes everywhere once a refresh is lost. Add your own wait and resend as well, because a `429` or a `503` refusal (`retry-after` plus top-level `"type": "error"`) only surfaces as an error. Secret-store reads and writes go in the `load_tokens()` and `save_tokens()` functions you write.